A bike-rental company spins off its route-suggestion chatbot into a fresh Vertex project in October 2026. The bot uses Claude Opus 5.5 and edits past messages. The new project shows thinking-signature 400s that nobody remembers from the old one, so someone proposes moving back.

Moving back is no safeguard. The error comes from the history-editing check, which rejects a thinking block after the system prompt, tools or earlier messages change. On Claude Opus 5.5 with `prefix_mismatch_behavior` unset, that 400 is possible rather than certain. On Amazon Bedrock and Vertex, this possible 400 applies to accounts and projects that first used Claude there on or after August 31, 2026. Older ones might or might not get it, so age never rules it out.

Either project needs the same work: strip thinking blocks or resend with `thinking.block_binding.prefix_mismatch_behavior: "drop_block"` under beta `thinking-binding-controls-2026-08-01`, then stop editing history.